Some custom tool calls in a Claude Managed Agents (beta) session must wait for a decision before your application executes them. The application approves or rejects such a call with a `user.tool_confirmation` event, and a rejected call is never run. In the Python SDK, a rejection looks like this:

```python
client.beta.sessions.events.send(
    "sesn_011CZkZAtmR3yMPDzynEDxu7",
    events=[
        {
            "type": "user.tool_confirmation",
            "tool_use_id": "sevt_011CZkZcNqT9bT4Xuw6Zr3Mo",
            "result": "deny",
            "deny_message": "Do not create issues in the production project. Use the staging project.",
        },
    ],
)
```

The calls that need this step are those whose `evaluated_permission` is `ask`.